A backend developer tuning a database-migration assistant spends the day in a shell. Each test run sends him to a browser to find the matching session in a list, and often he only wants to watch the run progress next to his editor.

The `ant` CLI has a command for this in Claude Managed Agents (beta on the Claude API and Claude Platform on AWS):

```
ant beta:sessions connect
```

It offers two ways to look at a session. One opens the same session viewer that the Claude Console provides, with its timeline minimap, transcript and Inspector side panel; that viewer is accessible only to Developers and Admins. The other follows the session in the terminal. For a quick check on a migration run he can stay in the shell, and for closer inspection he can open the viewer from the command line.